**Connecting BioRender to my own Claude account**

*Grad student here, using Claude on my own. How do I get it talking to my BioRender account?*

As an individual Claude user, you set up the BioRender connector in three steps:

1. Open BioRender in Claude's connectors directory.
2. Connect it to Claude.
3. Follow the instructions to authenticate with your BioRender account.

The last step uses your BioRender credentials, and the account must be active. When the connection is done, you can ask Claude to search BioRender's scientific templates and your own BioRender files. Be aware that some workplaces need an admin to turn BioRender on first, which can apply if your access runs through a university or employer.